**How many tools come with Claude's Yardi Deal Manager plugin, and what ground do they cover?**

The Yardi Deal Manager plugin for Claude lists 14 tools, and every tool name starts with the prefix `dm_`. The word after the prefix shows which of six areas the tool belongs to: deals (`dm_deals_`), object details (`dm_object_`), pending tasks (`dm_pendingtask_`), proposals (`dm_proposals_`), reports (`dm_reports_`) and tenants (`dm_tenant_`). Deals is the largest group with six tools. Reports has three, proposals has two, and object details, pending tasks and tenants have one each, which adds up to 14.